# Design note: trying a file transfer tool on a live Claude connector

**Problem.** We want to add a tool that receives files from Claude to our remote MCP server, using the experimental File Uploads and Downloads extension (`io.modelcontextprotocol/files`), which may have breaking changes. We want only our testers to see it at first.

**Constraint.** Adding the server by URL doesn't work for this test. Testing with Claude needs a published Connectors Directory listing with approved hosts, obtained by submitting the connector. Testers need accounts that have file transfers, and they must add the connector from the listing. A tester who added it by URL removes it at claude.ai/customize/connectors/yours and adds it from the directory. By default, a tool deployed on that connector is visible to everyone who uses it.

**Decision.**

* The server includes the new tool in `tools/list` responses (the MCP responses that list a server's tools) only for test accounts.
* `cacheScope` is set to `"private"` in all `tools/list` responses, including those sent to ordinary users.
* Each tester goes on the server's list of test accounts before connecting. Claude can keep an account's `tools/list` response for up to about six hours, so an account that connects first can wait that long for the tool to appear.

**Rejected option: a new test URL on the listing.** Adding or changing a server URL after Anthropic approved the hosts leads to results that include "has not approved this connector's current address". We would then have to request approval again, so the listing's URLs stay as they are during this test.